**Sorting three AWS accounts before offering ZDR on Amazon Bedrock: a case study**

A software company runs Claude on Amazon Bedrock in three AWS accounts and plans to offer zero data retention (ZDR) to eligible end customers, its business customers. It first tells its Anthropic account team which accounts it plans to use and which of those serve Claude Fable. It also asks whether it can offer ZDR and whether terms it accepted earlier cover it.

**Account A mixes eligible customers, ineligible customers and internal usage.** Opting in would apply ZDR to everything A sends to the models in AWS's program. The company moves the ineligible and internal traffic to another account that it won't opt in. It opts A in only after that move and after Anthropic approves A, an approval of the AWS account rather than of any end customer.

**Account B serves Claude Fable.** The company holds off on opting B in until the account team answers. It also leaves B's retention mode unchanged and contacts the team, since the mode `none` can block Claude Fable.

**Account C already serves end customers with Enterprise Frontier Safeguards.** The company doesn't choose C for ZDR.

With A opted in, one question remains: AWS's program might not include every model the terms cover. For each model A uses, the company sends the request under "Check a model's effective mode and allowed modes" in AWS's data retention guide, which exists only on the `bedrock-mantle` endpoint. When `allowed_modes` includes `none`, the account can use that model with ZDR. When it doesn't, the mode stays as it is and the account team gets contacted. After the checks pass, the company sets A's retention mode to `none` in each region it uses, so Amazon Bedrock blocks models that would store requests or responses.